**Installing Claude Code on macOS or Linux through a company proxy**

On a corporate network that sends traffic through a proxy, tell your shell where the proxy is before you start the Claude Code installer. If you don't know the URL, look in your browser's proxy settings or ask IT. Replace the placeholder address below with the real one:

```bash
export HTTP_PROXY=http://proxy.example.com:8080
export HTTPS_PROXY=http://proxy.example.com:8080
curl -fsSL https://claude.ai/install.sh | bash
```

The two `export` lines come ahead of the install command, and both variables get set: `HTTP_PROXY` and `HTTPS_PROXY`.